**Decision guide: does this end customer need a different EFS onboarding path?**

Platforms that offer Enterprise Frontier Safeguards (EFS, in beta) on Claude Models on Google Cloud (Google managed) give each end customer a user profile and send its ID with every request made for that customer. The standard onboarding steps assume a new customer who uses the platform's product and the platform's bucket. Ask these five questions before following them.

**Is there already a user profile for this customer?** Mark that profile as eligible. Do not create another.

**Does the customer buy API access from you?** Create the profile with `access_type` set to `passthrough`. The SDK spelling varies: Java and PHP use `accessType`, while C# and Go use `AccessType`.

**Do they serve Claude to customers of their own?** The customer eligibility rules for EFS govern this arrangement, so follow them.

**Are the people using your product unable to prompt the model?** Products of that kind have their own set of rules, and those apply here.

**Does the customer need their own bucket?** Start by asking your Anthropic account team for the full steps. The key and bucket are then set on the customer's user profile with the data controls API, which is in beta. Safety Cases for that customer, the records of possible misuse raised by automated review, are delivered to their bucket.

When the answer to all five is no, the standard path fits: match the customer against Anthropic's eligibility list, create and mark the profile, and confirm that `programs.efs.status` is `active` before sending requests.